# How to send a first message to Claude from Rust

Anthropic's Rust SDK for the Claude API is in beta. It is published on crates.io under the crate name `anthropic`, and the example below runs on the `tokio` async runtime.

**Step 1: Add both dependencies.**

```bash
cargo add anthropic
cargo add tokio --features macros,rt-multi-thread
```

**Step 2: Write the request.** This program asks Claude Opus 5.6 to answer a greeting through the Messages API, the interface that gives direct access to Claude models.

```rust
use anthropic::{
    Client,
    types::messages::{MessageCreateParams, MessageParam, Model},
};

#[tokio::main]
async fn main() -> anthropic::Result<()> {
    let client = Client::from_env()?;
    let params = MessageCreateParams::builder()
        .model(Model::ClaudeOpus5_6)
        .max_tokens(1024)
        .messages([MessageParam::user("Hello, Claude")])
        .build();
    let message = client.messages().create(params).await?;
    println!("{}", message.text());
    Ok(())
}
```

The client comes from `Client::from_env()`. A builder collects the model, the token limit and the message list, and `client.messages().create(params)` is awaited to get the reply. Calling `message.text()` gives the text to print.

**Step 3: Try the same request outside Rust.** Anthropic's command-line tool is called `ant`, and it can send this message without compiling anything. Install it, then run the matching command:

```bash
curl -fsSL https://platform.claude.com/install/ant.sh | sh

ant messages create \
  --model claude-opus-5-6 \
  --max-tokens 1024 \
  --message '{role: user, content: "Hello, Claude"}'
```

Each builder call has a counterpart among the flags. `Model::ClaudeOpus5_6` becomes the model ID `claude-opus-5-6`, `.max_tokens(1024)` becomes `--max-tokens 1024`, and `MessageParam::user("Hello, Claude")` becomes the value passed to `--message`.